**Code Review: An Overloaded System Prompt in a Python Support Bot**

The submitted `config.py` for a car insurance chatbot on the Claude API put the persona, company history, product list and business hours into one long system prompt. The author wanted to keep instructions apart from the customer conversation.

**Comment 1: move most of this out of the system prompt.** The wish to separate things is understandable, but Claude works best when the bulk of the prompt content sits in the first `User` turn. Role prompting, which means telling Claude who it is, is the only exception. Keep the system prompt to something like Anthropic's example, which gives a name, a company and duties:

```python
IDENTITY = """You are Eva, a friendly and knowledgeable AI assistant for Acme Insurance
Company. Your role is to warmly welcome customers and provide information on
Acme's insurance offerings, which include car insurance and electric car
insurance. You can also help customers get quotes for their insurance needs."""
```

**Comment 2: split the remainder by task.** One string constant per part lets you adjust a piece quickly while debugging. Here is a shortened version of the greeting and general guidance block:

```python
STATIC_GREETINGS_AND_GENERAL = """
<static_context>
Acme Insurance offers the following products:
- Car insurance
- Electric car insurance
- Two-wheeler insurance

Business hours: Monday-Friday, 9 AM - 5 PM EST
Customer service number: 1-800-123-4567
</static_context>
"""
```

The full version also carries company background inside the same `<static_context>` tags.

**Comment 3: check the balance.** After the split, reread the whole prompt. It should give Claude enough direction and context to answer appropriately, and still leave it flexible enough to handle a wide range of customer inquiries.